**My security firm has Red Team Access, so we're already cleared to use Claude on client engagements, right?**

Not on the tier alone. A Cyber Verification Program (CVP) tier such as Red Team Access doesn't by itself cover work you do for clients. Your firm needs two things: the CVP tier, and Anthropic's approval for external use, usually as a managed service.

To apply for external use, you must be an Owner or Primary Owner of a Claude account, or an Admin of a Claude Console account, that's approved for CVP. Open Cyber Productization in the Verification Portal, select "Register an offering," and complete the form for your managed service. You can't edit or withdraw that application after submitting it.